"I have never called Claude from my own code, and I don't know where to begin," says Hana, a biology graduate student who wants a script to help sort her lab notes.

Her starting point is "Accessing Claude with the API", the first section of the Claude Academy course "Building with the Claude API" at academy.claude.com. It suits a beginner because it opens with the first steps. The lessons come in this order:

- Accessing the API
- Getting an API key
- Making a request
- Multi-Turn conversations
- System prompts
- Temperature
- Response streaming
- Structured data

Hana can take the first three lessons to learn about access, a key and a single request. She can then continue with multi-turn conversations, system prompts, temperature, streaming and structured data. A quiz on accessing Claude with the API closes the section.